**What to supply when joining a Zoom Video SDK session on Windows**

Joining a session from a Windows app built on the Zoom Video SDK takes a session name and a JWT for authentication, and the minimal pattern also turns off audio connection in the join configuration. The name goes in `ctx.sessionName`, the JWT goes in `ctx.token`, and `ctx.audioOption.connect = false` handles the audio setting. All three belong to `ctx`, a `ZoomVideoSDKSessionContext`, which is handed over with `sdk->joinSession(ctx)`. Zoom's VSDK_SkeletonDemo sample follows this approach, according to the Zoom plugin for Claude's samples guide.